**Is the "different conversation" fix only for the first-party API?**

*We run Claude Sonnet 5.5 through Microsoft Foundry. I assumed the preserved-thinking fix for "bound to a different conversation" errors was for the Claude API only.*

It covers Foundry too. The fix for a rejected thinking block is stable on the Claude API, Amazon Bedrock (including bedrock-runtime), Claude Platform on AWS, Claude Models on Google Cloud (Anthropic managed and Google managed) and Microsoft Foundry.

The supported models are:

- `claude-fable-5-2`, `claude-fable-5-1`
- `claude-mythos-5-2`, `claude-mythos-5-1`
- `claude-opus-5-6`, `claude-opus-5-5`
- `claude-sonnet-5-6`, `claude-sonnet-5-5`
- `claude-haiku-5-5`

One part still needs a beta. The short-term setting, `thinking.block_binding.prefix_mismatch_behavior` set to `"drop_block"`, which discards the invalid thinking, requires the header `anthropic-beta: thinking-binding-controls-2026-08-01`.